**`display_number` on `computer_20241022`**

`display_number` is an optional field of the computer use tool version `computer_20241022` in the Claude API beta Messages endpoint (POST `/v1/messages`). It gives the X11 display number for the display, for example 0 or 1. The value is a number with a minimum of 0, or null, and a definition is complete without it.

```json
{
  "type": "computer_20241022",
  "name": "computer",
  "display_width_px": 1024,
  "display_height_px": 768,
  "display_number": 1
}
```